**Q: Does Zoom expose meetings, docs and whiteboards through one MCP endpoint or several? And where do I look for the whiteboard setup?**

There are three separate surfaces, according to the MCP error reference in the partner-built Zoom plugin for Claude (anthropics/knowledge-work-plugins):

- the Zoom MCP server at `mcp-us.zoom.us/mcp/zoom/streamable`
- the Zoom Docs MCP server at `mcp.zoom.us/mcp/docs/streamable`
- the Whiteboard MCP server at `mcp-us.zoom.us/mcp/whiteboard/streamable`

Note that the Docs host is `mcp.zoom.us`, while the other two use `mcp-us.zoom.us`. For Whiteboard-specific auth, scopes and identifier mapping, the reference directs you to the plugin's dedicated Whiteboard MCP skill.